Citation tiering in the `ip-legal` plugin of Anthropic's claude-for-legal repository sorts citations by where they came from. One retrieved through the CourtListener or Descrybe legal research connectors is tagged with its source and can be traced back. One drawn from the model's knowledge or from web search is tagged `[verify]` or `[verify-pinpoint]`, and it should be checked against a primary source before anyone relies on it. The aim is to direct verification time where it matters.